How much work is a Zoom chat bot integration? A product manager is sizing the job for next sprint and asks how many distinct calls the developers would have to support.

According to the Chatbot API inventory in the Zoom plugin for Claude (Anthropic's knowledge-work-plugins repository), the surface is small. It lists 4 endpoint operations spread over 3 path templates, and all of them sit under 1 tag, "Chatbot Messages". A tag is the label that groups related operations, and a path template is a URL pattern that may contain placeholders such as `{message_id}`.

The four operations are sending a chatbot message, editing one, deleting one, and link unfurls. There are fewer paths than operations because edit and delete both use `/im/chat/messages/{message_id}`. She can write four line items in her estimate and have covered the full Zoom Chatbot API inventory.